**`developer` and `.claude/skills`: wider trust in release 0.20.0**

The `developer` role and a repository's `.claude/skills` directory both gained influence in self-hosted Claude Managed Agents 0.20.0. A `developer` became able to set session metadata to pose as someone else, so if a service trusts that metadata in headers or agent tokens, keep the role for people you trust. Agents were also told to follow the skills in `.claude/skills` of a session's Git repository, which makes it necessary to check who can commit there.